An administrator might confirm that a Claude Enterprise MCP tunnel's server certificate keeps getting renewed and conclude that every certificate is covered. That conclusion misses one date. The daily renewal, used with a setup token or your own certificate authority, signs new server certificates without examining when the signing authority itself runs out. So the remaining check is the CA's expiry date, and the place to find it is the tunnel's page in claude.ai.